Consultants at a small advisory firm ask their in-house assistant for client deliverables: a cost model in a spreadsheet, a ten-slide summary and a written memo. Partners want files that stick to the brief and look ready to send. The developer, currently on Claude Opus 4.8, is deciding whether a newer model would reduce the rework.

Enterprise workflows are one of the areas where Claude Fable 5 improves on Claude Opus 4.8. Claude Fable 5 follows instructions, stays within the scope that it was given, and produces professional-grade output on four kinds of work: financial analysis, spreadsheets, slides and documents. Those cover everything the firm produces.

The developer can state the scope of each deliverable in the prompt and run the firm's real briefs through Claude Fable 5. Since the model behaves differently from Claude Opus 4.8 in several ways, the existing prompts might need updates.